Approval prompts appear for a museum cataloguing assistant's own `update_record` function, yet never when the agent uses a built-in tool or one supplied by an MCP server. The developer built the client from the simple Python streaming loop for custom tools in Claude Managed Agents (beta).

Among tool events, that loop matches only `agent.custom_tool_use`. Built-in and MCP calls have their own event types, `agent.tool_use` and `agent.mcp_tool_use`. Under the `auto` permission policy a call can pause for approval, so the loop needs an added `ask` branch for those tools, answering a paused call with a confirmation:

```python
client.beta.sessions.events.send(
    session.id,
    events=[{
        "type": "user.tool_confirmation",
        "tool_use_id": event.id,
        "result": "allow" if approved else "deny",
    }],
)
```

Here `approved` is the curator's decision. If nobody is watching the run, the answer should be `deny`, and the client must never reply `allow` to every paused call.